**When is the Claude advisor tool a poor choice?**

*Should I just add the advisor tool to every request we send? We have a FAQ bot, a chat product with a model dropdown, and a few very hard jobs.*

Adding it everywhere isn't advisable. The advisor tool (beta, Claude API) has an executor model consult a higher-intelligence advisor model for planning, and it is a weaker fit in three situations. Single-turn Q&A, like your FAQ bot, has nothing to plan. A pure pass-through model picker, if that describes your dropdown, already lets users choose their own cost and quality tradeoff. Workloads where every turn genuinely needs the advisor model's full capability are the third case, and your hardest jobs may belong there. The tool suits long agentic tasks with mostly mechanical turns.